Owen has just inherited the infrastructure of a media startup from a colleague who left few notes. He knows that several of the company's cloud buckets were registered with its Claude organization, and he wants to see which ones, starting with the latest.

Those registrations are External Storage, meaning buckets in the organization's own cloud account. Two of the Claude API's beta Organization endpoints read them:

```
GET /v1/organizations/external_storage
GET /v1/organizations/external_storage/{external_storage_id}
```

List External Storage returns the organization's External Storage ordered newest first, so the most recent entry is at the top of what Owen receives. When one entry needs a closer look, Get External Storage fetches that single item in the organization, identified by the `external_storage_id` in the path.